Writing a funding proposal for a low-cost teaching tool, a science outreach coordinator struggles to argue that something of modest capability deserves support. The Optimization Function Selection skill in Anthropic's bio-research plugin, which helps define what success means for a project, offers the Foldscope as a model. Its assessment reads "Massive reach × modest utility = transformative for education": the microscope's usefulness is only moderate, but it is multiplied across millions of students globally. The skill's suggested framing is "Democratizes microscopy for global education." That sentence puts the weight on who gains access, which is the axis where the Foldscope scores VERY HIGH. The coordinator can build the proposal the same way, stating the tool's modest utility honestly and leading with the number of learners it reaches.